**I'm porting my Zoom web meeting code from the full-page view to the embedded one. The meeting password option has the same name in both, so I can copy that line over unchanged, can't I?**

No, the spelling changes, and the `zoom-meeting-sdk-web` skill in the partner-built Zoom plugin (in the `anthropics/knowledge-work-plugins` repository) lists this among its key gotchas for the Zoom Meeting SDK for Web. Client View, the full-page option, expects `passWord` with a capital W. Component View, the embeddable option, expects `password` in all lowercase letters. The skill also counts using `passWord` instead of `password` among the common failure points of a Component View integration. A Component View join, on a client from `ZoomMtgEmbedded.createClient()`, looks like this:

```ts
await client.join({ signature, sdkKey, meetingNumber, userName, password });
```